A nonprofit keeps its files on Google Cloud, and its volunteer developer must copy hours-long board meeting recordings from Zoom into a bucket there. The Zoom plugin's Recording Download Pipeline in anthropics/knowledge-work-plugins has a Google Cloud Storage example built on `@google-cloud/storage`:

```javascript
const gcsFile = bucket.file(filePath);

return new Promise((resolve, reject) => {
  const writeStream = gcsFile.createWriteStream({
    metadata: {
      contentType: getContentType(file.file_extension),
      metadata: {
        meetingUuid: meetingUuid,
        fileType: file.file_type
      }
    },
    resumable: true  // Important for large files
  });

  response.data.pipe(writeStream)
    .on('finish', () => resolve(`gs://your-recordings-bucket/${filePath}`))
    .on('error', reject);
});
```

`response.data` is the stream downloaded from Zoom, and it is piped into the write stream for the target file. The example sets `resumable: true` and marks it as important for large files. On the `finish` event the promise resolves with the `gs://` path; on `error` it rejects.